**Q: My Claude Agent SDK agent never finishes. Network is fine. Can a config mistake make it hang rather than just fail?**

It can, and a typo in a tool name is one such mistake. In the Claude Agent SDK for Python, `allowed_tools` holds tool names, and each entry has to match the tool's actual name. If an entry has the wrong server prefix or a spelling error, the agent may loop, trying again and again to call the tool, which looks like a hang.

The sign to look for is repeated failed tool calls in the console. When you see them, compare each `allowed_tools` entry with the real name. MCP (Model Context Protocol) tools are named `mcp__{server_key}__{tool_name}`, so check both the prefix and the spelling.